**In what order does a file check run, and does the upload wait?**

*Sequence of events for an enforced claude.ai file check?*

File checks are a beta Inference hooks feature for Claude Enterprise. Assume **Check files** and **Enforce verdicts** are on, shadow mode is off, and the upload falls inside the rollout percentage. After a member attaches a covered file:

1. Anthropic compares it with your organization's size limit. An oversized file is refused by default, with no request sent.
2. Anthropic reads the file's sensitivity labels.
3. Anthropic sends a file frame, the request describing the file, to your AI security server.
4. Your server returns a verdict within the **File verdict timeout (ms)** that you set.

The upload waits for that verdict.